When `evaluated_permission` is missing from a `BetaManagedAgentsAgentCustomToolUseEvent`, the event for a custom tool call in Claude Managed Agents on Amazon Bedrock (beta), no decision is shown and the server may have refused the call. The client should run the tool only after a `session.status_idle` event lists the call's id in `stop_reason.event_ids`. That rule holds even if the listing takes a long time or never happens.